**Q: Zapier for Sales raises the Stripe invoice as soon as the proposal goes out, doesn't it?**

No, the invoice waits for the signature. The proposal-tracking component of the Zapier for Sales plugin, per its Claude marketplace listing, sends and tracks PandaDoc and Docusign proposals through Zapier and creates Stripe invoices once those proposals are signed. It also alerts the rep in Slack. Sending is the earlier step, and Stripe invoicing is tied to signing. The component is meant for requests such as "send the proposal" or "contract status", covering both getting a proposal out and checking on it later.